**An allowlist that blocks Anthropic changes your tunnel routes**

Being outside your network doesn't settle whether an OAuth authorization server needs tunnel access. If that server filters by source IP and its allowlist blocks Anthropic, OAuth sign-in through a Claude Enterprise MCP tunnel requires a route to it. The same requirement applies to an authorization server that runs inside your network. In both situations, add a route (a name paired with a `scheme://host:port` internal URL) for the authorization server alongside the routes for your MCP servers.